Bedtime stories from a children's storytelling app on the Claude API are graded acceptable or unacceptable. Two prompts read differently to the developer, yet the gap between their pass rates is smaller than the eval's noise.

One way to raise an eval's resolution, its ability to see a real effect above noise, is to replace the binary pass/fail metric. A pairwise metric compares two outputs for the same case and records which is better. A continuous metric scores each output along a scale.

This lever ranks third in order of cost, after adding reps (the cheapest) and adding cases, so he weighs those two first. If he moves to pairwise grading with an LLM judge, he randomises the A/B order per case or scores both orders and averages, to counter position bias. He also tells the judge not to reward length for its own sake.